Only the finished answer matters in a command-line utility that hiking guides use to look up trail reports. The Go author has a search tool ready and no interest in handling the intermediate exchanges between Claude and that tool.

The tool runner in the Claude Go SDK (beta) manages that request/response cycle. Create it with `client.Beta.Messages.NewToolRunner`, passing a slice of tools and a `BetaToolRunnerParams` that wraps the message parameters. `RunToCompletion(ctx)` then yields the final message and an error.

```go
runner := client.Beta.Messages.NewToolRunner(
	[]anthropic.BetaTool{searchDocuments},
	anthropic.BetaToolRunnerParams{
		BetaMessageNewParams: anthropic.BetaMessageNewParams{
			Model:     anthropic.ModelClaudeOpus5_6,
			MaxTokens: 1024,
			Messages: []anthropic.BetaMessageParam{
				anthropic.NewBetaUserMessage(anthropic.NewBetaTextBlock(
					"Find recent reports on the ridge trail",
				)),
			},
		},
	},
)

finalMessage, err := runner.RunToCompletion(ctx)
```

`searchDocuments` is the author's tool, and the model is Claude Opus 5.6. For human-in-the-loop approval, custom logging or conditional execution, use a manual loop instead.